**SharePoint and OneDrive read tools**

`sharepoint_search` and `sharepoint_folder_search` search SharePoint and OneDrive on behalf of Claude through the local Microsoft 365 connector in Claude Desktop. `sharepoint_find_site` finds a SharePoint site, and it requires Claude Desktop 19.39161.0 or later. The pair `sharepoint_get_lists` and `sharepoint_get_list_items` finds the lists and the pages library of a SharePoint site and reads the items in a list.